**Terraform provider and Managed Agents model changes**

The Terraform provider can manage a Claude Managed Agents (beta) agent as a resource. When such an agent moves to a new Claude model, the new `model` object, which holds the model ID and chosen settings like `effort`, `speed` or `inference_geo`, goes in the agent's resource. If the resource is left unchanged, the next `terraform apply` changes the model back.